# How many connections a Zoom RTMS client opens

Two WebSocket connections are needed to receive a Zoom RTMS stream, because control and data travel separately. Handshake, heartbeat and start/stop messages make up the control plane and belong to the connection called the signaling WebSocket. Audio, video, transcript, chat and share make up the data plane and arrive on the connection called the media WebSocket. The Zoom plugin's SDK-free RTMS example in anthropics/knowledge-work-plugins describes this two-socket design.